**Getting up to 300K output tokens from Claude**

A job that needs more than 128K output tokens from one Claude API request can reach 300K by running in batches on a supported model. Nine models qualify: Opus 4.6, 4.7, 4.8, 5 and 5.5, Sonnet 4.6, 5 and 5.5, and Haiku 5.5. The feature that provides the higher ceiling is the extended output beta. A newer version number doesn't imply support, since Claude Opus 5.6 and Claude Sonnet 5.6 lack it, as do Claude Mythos Preview, Claude Opus 4.5 and Claude Haiku 4.5.